**Our HTTP client retries every 503 automatically. Is that safe when creating Workspaces with the Claude API?**

No, add an exception. Create Workspace (`POST /v1/organizations/workspaces`) can return HTTP 503 with `workspace_created_incomplete` in `error.details.error_code`, and in that case the Workspace was created. What went wrong is that some of what the request asked for did not take effect, or may not have. Don't send the create request again.

Instead, read the error's `message`. It says what to do with the existing Workspace, which is identified by `workspace_id`. Have your client inspect the error code before it retries a 503 from this endpoint, and stop when it sees `workspace_created_incomplete`.